**Q: I'm new to this. My company gave me Claude Desktop connected to Microsoft Foundry, and I work in Manual mode in the Claude tab. If a shell command is judged risky, do I get a prompt so I can allow it anyway?**

No prompt appears. In Claude Desktop on 3P, version 19.39161.1 or later, a **Manual** mode session in the Claude tab asks the inference provider (Microsoft Foundry in your case) to review Claude's shell commands. When that review flags a command, the command doesn't run, and Claude doesn't ask you about it. A command that gets no verdict at all is handled differently: there, your organization's `builtinToolPolicy` setting decides what happens.